A team that runs Claude Tag in a self-hosted environment can't assume that its allow and block rules for hosts apply to Claude's traffic. Those rules, the domain entries that Claude Enterprise organizations can manage through the beta Claude Tag API, work only on requests that travel through Claude Tag's network layer. Self-hosting the sandbox might route around that layer, which is called Agent Proxy.